`prompts/00b-judge-setup.md` in Anthropic's Claude Code Migration Kit builds the judge before Step 1. It categorizes tests, rewrites them for portability under adversarial review, and validates against both the original and deliberately broken code. RUN-NOTES.md lists it as "Designed, not yet dogfooded": no run has exercised it, and the "validate against broken code" step in particular is new to the kit and unrun. The notes advise treating its output as a draft to debug until a future run dogfoods it.